Manual fixes now work for Hannah, a solo founder, and she wants new errors to trigger them automatically. In her error tracker's settings, though, the checkbox she needs is greyed out.

The Sentry autofix quickstart (anthropics/claude-quickstarts) sets up webhooks only after the CLI path, `npm run fix -- <SHORT-ID>`, works. In Sentry, she goes to Settings > Developer Settings > New Internal Integration, sets the webhook URL to `<tunnel>/webhooks/sentry`, and checks `issue` under Webhooks. A disabled `issue` checkbox means the integration lacks read permission on issues and events, so she grants that under Permissions first.

The integration's Client Secret goes in `.env` as `SENTRY_CLIENT_SECRET`. Then she starts the server:

```bash
npm run dev
```